**Timing from the model, context from the server**

Responsibility for a mid-task consultation between two Claude models is divided. The working model, called the executor, picks the moment to ask for guidance, as it does with any tool. It passes no question and no summary, because the server provides the context to the consulted model. That is why the Messages API response shows a `server_tool_use` block with `name: "advisor"` and nothing in `input` whenever the beta advisor tool is used.